# Design note: why Claude Code ties plugin suggestions to a marketplace's source

Claude Code suggests plugins from marketplaces that an administrator has named in the managed setting `pluginSuggestionMarketplaces`. That list holds names, and a name says nothing about where a marketplace came from. If the name were the only test, an unrelated source could register under an allowlisted name and get its plugins suggested throughout the organization.

Claude Code closes that gap with a source check. On a machine where the allowlisted name is registered from a different source, none of that marketplace's suggestions appear. A machine where the marketplace isn't registered at all shows none either.

For the check to work, the administrator states the expected source. Any marketplace other than the official Anthropic marketplace needs a declaration in managed settings, in one of two forms: that name's entry in `extraKnownMarketplaces`, or an entry in `strictKnownMarketplaces`. With the first form and a GitHub repository, `managed-settings.json` reads:

```json
{
  "extraKnownMarketplaces": {
    "your-marketplace": {
      "source": {
        "source": "github",
        "repo": "your-org/your-marketplace"
      }
    }
  },
  "pluginSuggestionMarketplaces": ["your-marketplace"]
}
```

The official marketplace is the one exception. Its name, `claude-plugins-official`, can't register from anywhere but the official Anthropic source, so the name already identifies the source. Allowlisting it takes a single key and no declaration:

```json
{
  "pluginSuggestionMarketplaces": ["claude-plugins-official"]
}
```